**I have an upgraded claude.ai project open in my browser. Can I get its ID from here, with no API call?**

Yes, the address bar has it. Find `/project/` in the URL and copy what comes after it. If the URL contains a question mark, stop just before it, because the question mark and everything after it aren't part of the ID.

This ID belongs to the upgraded project, the one in the new projects experience that the upgrade created when it archived the classic project. It differs from the classic project's ID, and no field links the two. Use it with the project tag endpoints (beta, header `ce-project-tags-2026-10-09`) to tag new work, which runs in the upgraded project.